**`gcloud auth application-default print-access-token` for List Review Cases**

`gcloud auth application-default print-access-token` prints a Google access token, and that token authenticates a curl call to the beta List Review Cases endpoint on Google Cloud (Anthropic managed). The endpoint lists Anthropic's compliance review cases about flagged messages. The shell runs the command inside `$(...)` and places its output after `Bearer` in the `Authorization` header.

```bash
-H "Authorization: Bearer $(gcloud auth application-default print-access-token)"
```